**Q: We're a logistics enterprise comparing several AI vendors this quarter. Our architects want hands-on time with the Claude API before anyone signs off. Can they activate an evaluation period themselves?**

They can't turn one on themselves, because the Claude API has no self-serve trial. For a company evaluating the Claude API for enterprise use, the route is to contact Anthropic's sales team at claude.com/contact-sales and ask about a trial. Creating accounts won't produce free usage in the meantime, since there is no free tier and new accounts don't include free credits. Architects who want to begin right away can buy credits on the Billing page in the Claude Console (`platform.claude.com/spending/billing`), where purchases start at $5 USD.